# Four misconceptions about Claude's thinking

Developers new to thinking in the Claude Messages API often arrive with assumptions that don't match its behavior. Each claim below is wrong, and the correction follows it.

**"`budget_tokens` is a hard limit."** In manual extended thinking, the legacy mode written as `thinking: {"type": "enabled", "budget_tokens": N}`, the number is a target for how many tokens Claude uses for thinking. It is not a strict cap.

**"The budget measures the thinking text I get back."** The budget applies to the full thinking. The summary that the response returns is not what it measures.

**"An empty `thinking` field means something broke, so I can drop the block."** On Claude 4.7 and later models and on Claude Mythos Preview, the `display` field of the `thinking` parameter defaults to `"omitted"`, and that setting leaves the block's `thinking` field empty by design. A request that wants readable content asks for a summary:

```json
"thinking": {"type": "adaptive", "display": "summarized"}
```

An empty block still has to be passed back to the API.

**"Every Claude model lets me switch thinking off."** The Fable and Mythos models listed here use adaptive thinking, in which Claude determines when and how much to think, and it can't be turned off:

| Family | Model IDs with always-on adaptive thinking |
| --- | --- |
| Claude Fable 5.2, 5.1, 5 | `claude-fable-5-2`, `claude-fable-5-1`, `claude-fable-5` |
| Claude Mythos 5.2, 5.1, 5 | `claude-mythos-5-2`, `claude-mythos-5-1`, `claude-mythos-5` |

Always-on describes the mode, not each response. Adaptive thinking lets Claude skip thinking for a request that doesn't need it, and that response then contains no `thinking` block.